**Q: When a business term has two meanings, I assume the data-context-extractor skill's domain template has you pick one official definition and drop the other. Correct?**

No. The Entity Clarification part of the domain template, which belongs to the data-context-extractor skill in Anthropic's Data Analyst plugin, keeps each meaning that the ambiguous term can have. Every meaning gets its definition, its table and its ID field, and the part ends with an instruction to always clarify which meaning is intended before querying:

```markdown
**"[AMBIGUOUS_TERM]" can mean:**
- **[MEANING_1]**: [DEFINITION] ([TABLE]: [ID_FIELD])
- **[MEANING_2]**: [DEFINITION] ([TABLE]: [ID_FIELD])

Always clarify which one before querying.
```